An administrator might assume that views of covered content by Anthropic employees are being recorded because the organization attached its encryption key some time ago. That assumption can be wrong: the recording feature, Access Transparency, might not be active. The Anthropic account representative is the person to ask for confirmation whenever an organization already has a customer-managed encryption key (CMEK) in place.